**Why does the Java streaming example say `64000L`?**

The suffix marks a Java `long`, the form in which the token limit is given when building this Claude request with the Anthropic Java SDK. The value goes to `maxTokens`, alongside the model name `claude-opus-5-6` and a user message. All three are set on the builder returned by `MessageCreateParams.builder()`, and the built object is what the streaming call receives.

```java
MessageCreateParams params = MessageCreateParams.builder()
    .model("claude-opus-5-6")
    .maxTokens(64000L)
    .addUserMessage("Write a haiku")
    .build();

try (StreamResponse<RawMessageStreamEvent> streamResponse = client.messages().createStreaming(params)) {
    streamResponse.stream()
        .flatMap(event -> event.contentBlockDelta().stream())
        .flatMap(deltaEvent -> deltaEvent.delta().text().stream())
        .forEach(textDelta -> System.out.print(textDelta.text()));
}
```